A community legal skill, once installed, operates with the same access its user has to client data, matter files and the team's playbook. Four layers of defense respond to that exposure, and no single one is considered enough: an allowlist controlled by an admin, showing the raw `SKILL.md` rather than a summary, heuristic scanning, and human approval on every occasion. This is the security posture of the Legal Builder Hub plugin in Anthropic's `claude-for-legal` repository, under which installs and updates alike count as trust decisions.